Running Claude Desktop apps don't begin sending session and token counts the instant an administrator enables reporting. Each one starts at its next configuration check, and by default those checks come every 10 minutes. Enabling takes the Owner or Primary Owner role in a third-party (Desktop 3P) deployment, and it isn't possible for organizations that have customer-managed encryption keys or are HIPAA-ready. The path is **Organization settings > Desktop 3P > Telemetry & updates**, where the switch is named **Report desktop usage to this organization**.